**New hire here. My ticket says "add end-customer attribution to our Claude API calls." What does finished look like?**

The ticket is about user profiles, the Claude Platform records that identify which end customer a request is for. The work goes in the code that serves your end customers, and it's finished when four things are true:

1. Each end customer has one profile, created with `POST /v1/user_profiles`.
2. You keep the opaque ID that the call returns, which begins with `uprof_`.
3. Every request made for that customer sends the ID.
4. You have checked that their requests really carry it.

Before creating the first profile, find out whether your company uses Claude through a cloud platform. If so, that platform determines which organization holds your user profiles and how you send their IDs.